**My bulk import into Claude Tag started failing with `credential_limit_exceeded`. Looks like throttling, so I added backoff, but it never recovers. How long should I wait?**

Waiting won't clear it, because the error is about capacity and not request speed. The Claude Tag API (beta, Claude Enterprise only) returns `400` with `credential_limit_exceeded` when you try to add a credential to a Bundle that already holds 100.

That total covers every credential in the Bundle, including the ones that people added, so your import can stop well before it has created 100 itself. Use `GET /credentials` on the Bundle to page through what's there and delete what you no longer need. Any entry with `read_only` set to `true` has to be deleted in claude.ai, since the API refuses that request.